"Blocked — safety status unknown" heads the first listing for any `breakdown-diagnosis` downtime record that arrives without `safety_flagged`. Such records contribute nothing to the two downtime rankings, the totals or the priced losses, and they stay outside the downtime figures saved in the record for that production day. Rows from MES and historian systems are not affected. In the same day record, `data_problems_count` matches the number in the Data problems table. The overnight skill applying these rules is `morning-plant-pulse`, part of the Claude for Manufacturing plugin.